One fortieth, one twentieth, or one tenth of the base input price: these are the three rates that the Claude API charges for input tokens served from a stored prompt prefix. The one-fortieth rate (0.025x) belongs to Claude Fable 5.2 and 5.1 and to Claude Mythos 5.2 and 5.1. Claude Opus 5.6 and 5.5 and Claude Sonnet 5.6 and 5.5 get one twentieth (0.05x). Every other model pays one tenth (0.1x). The rate in question is the prompt cache read price, and no single figure covers all models.